**Making "complete" mean "tested"**

A team that wants a completion report from Claude to come with test results should write that expectation down as an instruction, for example: "Run the tests before reporting a task complete, and show the output." Finishing a task then includes verifying it. According to Claude Academy's AI-native SDLC playbook, which calls this step making verification part of "done," the place for the instruction is the CLAUDE.md file.